**Q: With next-steps installed, there's faint text in my prompt box after a reply. That's the first suggestion, and Tab grabs it, correct?**

Correct. The next-steps plugin, found in the anthropics/claude-plugins-community repository, lists up to three suggested prompts above the input box after each turn, and it also shows the top one inside the box as dim ghost text. Pressing Tab accepts that ghost text. This shortcut covers only the top suggestion; for the second or third, press `2` or `3` from an empty prompt box or click it. The plugin never submits a prompt on its own, so you still press Enter to send.